**Reading the parent channel behind a Claude Tag model or reply mode**

A parent channel is one of the settings levels from which a Claude Tag Slack channel's `model` or `reply_mode` can come, and its identifier begins with `slch_`. The Anthropic Terraform provider exposes that parent identifier as a read-only string whose name is simply `slack_channel_id`; the enclosing block is what marks it as the parent's. In the `anthropic_beta_claude_tag_slack_channel` data source, those blocks are `sources.model.slack_parent_channel` and `sources.reply_mode.slack_parent_channel`.

```
sources.reply_mode.slack_parent_channel.slack_channel_id
sources.model.slack_parent_channel.slack_channel_id
```